A developer at a small broadcasting studio wants her Windows application to feed its own pictures into a Zoom session in place of a webcam, and she would like working code to start from. The Zoom plugin in Anthropic's knowledge-work-plugins GitHub repository, kept under `partner-built/zoom-plugin`, contains a Windows Video SDK example called "Send Raw Video". It gives C++ code for sending custom video into a Zoom Video SDK session as a virtual camera, built around a `VideoSource` class with a header file and an implementation file.

When she wants Zoom's own reference implementation to compare against, the example names it: the official sample is `VSDK_sendRawVideo`, found in Zoom's videosdk-windows-rawdata-sample repository at https://github.com/zoom/videosdk-windows-rawdata-sample.